If you gave your Helm install of a Claude Enterprise MCP tunnel a name of its own, edit the `kubectl` commands before running them. Take an install called `tunnel-east`. Listing its pods for the `doctor` check, which shows how the tunnel client connects to Anthropic, and deleting its stored setup token Secret look like this:

```bash
kubectl -n tunnel-east get pods -l app.kubernetes.io/component=gateway
kubectl -n tunnel-east delete secret tunnel-setup
```

Here `tunnel-east` replaces the install name that these commands otherwise assume, `mcp-tunnel`.